**Design note: managing response time on Claude Mythos 5.2**

Our organization is verified through an Anthropic verification program, which Claude Mythos 5.2 requires. The question is how to keep an interactive tool responsive on the Claude API.

**Baseline.** Claude Mythos 5.2 has a comparative latency of Moderate, as do Claude Fable 5.2 and Claude Opus 5.6. Claude Sonnet 5.6 is Fast and Claude Haiku 5.5 is Fastest. These labels rank the current lineup. The time we observe depends on how long the prompt is, how long the output is, and the thinking effort.

**Effort.** Claude Mythos 5.2 runs adaptive thinking at all times: the model determines how much to think, guided by the effort parameter. Our older code set `budget_tokens`, which belongs to extended thinking, the manual mode of earlier models. Effort is the control we design around now, and it starts at `high`. Claude Fable 5.2 shares that default, while Claude Opus 5.6, Sonnet 5.6 and Haiku 5.5 start at `medium`, so a comparison run at defaults uses unequal settings. Adaptive thinking is always on for Claude Fable 5.2, Opus 5.6 and Sonnet 5.6 too, whereas Claude Haiku 5.5 is described simply as adaptive.

**Fast mode.** For Messages API requests, fast mode speeds up output from Claude Mythos 5.2 at premium pricing.

**Changing models.** Base prices per million input / output tokens are $8 / $40 for Claude Mythos 5.2 and Fable 5.2, $4 / $20 for Claude Opus 5.6, $2 / $10 for Claude Sonnet 5.6, and from $0.10 / $0.50 for Claude Haiku 5.5. A switch among them keeps the 1M context window and 128K max output, which all five share.